Marco, a data analyst, uses Claude Code through an app his employer set up, and he never signed in to AWS himself. One afternoon a request fails with `AWS authentication failed`. A coworker tells him to run `aws sso login`, but Marco notices that the hint in his message says credentials are managed by this environment.

That hint changes the fix. It means the app that launched Claude Code owns the credential, so the usual refresh steps, such as renewing an SSO sign-in or running a refresh command, don't apply to him. His options are to retry or to contact his administrator.

The same rule holds when that hint appears in two other Claude Code messages: `AWS credentials expired or invalid` and `Google Cloud credentials expired or invalid`.